# Sign in with Claude: how the flow works

Sign in with Claude lets an application sign its users in with their Claude account. The host `auth.claude.com` handles the sign-in and the user's approval of the app. The feature is a Beta Service, which means prerelease software: its endpoints, parameters and behavior can change during the beta, and it might not be suitable for production use.

One task comes before any code. The developer sets up a sign-in app, which is an OAuth app registration, and copies its client ID from platform.claude.com. A client ID looks like `clid_01ABcDeFgHiJkLmNoPqRsTuV`.

After that, the app's back end runs five steps each time a user clicks the sign-in button:

1. **Redirect.** The back end answers the click with a 302 to the authorization endpoint, `https://auth.claude.com/oauth/authorize`. The URL carries a Proof Key for Code Exchange (PKCE) code challenge, the hash of a random value called the code verifier. On Claude's side, the user signs in and approves the app.
2. **Check the callback.** The browser returns with a code, `state` and `iss`. The back end checks `state`, a random value that it created for this sign-in, and `iss`, which names the issuer.
3. **Exchange the code.** The back end sends the code and the code verifier to `auth.claude.com` and receives an ID token.
4. **Validate the ID token.**
5. **Create or link the account** in the app.

The browser takes part in the click, the redirects and the approval. The checks, the exchange and the account work happen on the back end.

No SDK covers `auth.claude.com`, so the back end calls it directly over HTTP. In Python, Anthropic's example code makes requests with `httpx` and computes the PKCE challenge with `create_s256_code_challenge`, imported from `authlib.oauth2.rfc7636`.